**Daily brief: design for unattended failure**

Daily brief, Anthropic's quickstart agent that posts a weekday summary of Slack channels and GitHub pull requests, is designed mostly around "failing well when nobody is watching," according to its README. Every source it reads has a bookmark, so nothing is lost when a run is late or skipped. A ledger keeps yesterday's items from being repeated. When a source cannot be read, the brief reports it as unreadable and never as a quiet day. The post is confirmed before anything is recorded.